Session deletion and file deletion are separate API operations in Claude Managed Agents, the beta product that runs Claude as an autonomous agent on managed infrastructure. The first targets a session, which is a running agent instance with history, sandbox state and outputs stored server-side. The second targets files that you uploaded, which need their own deletion. Neither is tied to a particular moment, since the API accepts both at any time.